Following a coworker's notes, the developer of a karaoke playlist suggester expects a box for a URL when connecting Claude's traces to a monitoring service. The form in the Claude Console shows no such box and asks for an API key.

The difference comes from the **Provider** field on the destination form of Claude Platform's OpenTelemetry export. A destination tells the Claude API an observability platform's OTLP endpoint and how to authenticate with it. When the selected provider is a listed platform, the Console asks for that platform's own details, such as an API key, in place of **OTLP endpoint URL**, **Request headers**, and **Traces endpoint URL**.

Those three fields go with **Custom**, the choice for a platform that isn't listed. Because the developer's service is listed, she supplies the details requested. She may leave **Name** blank, since that field is optional.